A technician facing a stopped machine can reach plenty of evidence but has no time to pull it together. Five inputs are on hand, and in descending order of value they are the free-text close-out notes on past work orders, the window of sensor data, the maintenance history, photos, and the manufacturer's manual. Assembling them is the job of the breakdown-diagnosis skill, which belongs to Anthropic's Claude for Manufacturing plugin in the anthropics/claude-plugins-official repository on GitHub. Both the ranking and the rationale come from the skill's reference file, `evidence-sources.md`.